The caching ceiling, in a Claude API cost review, is the most that prompt caching could save on a workload. It is computed from the spend on input that many requests share and that stays byte-identical between them, which is the content that would become the cached prefix. That spend is re-billed at the cache-read rate of the model actually in use. The cache-read rate is a fraction of the base input price, and the fraction differs by model, so it has to be looked up for the model being priced.